Owen teaches engineering and is drafting test questions for an agent that does calculations. His early drafts were vague, and correct answers kept getting marked wrong because of differing decimal places. He wants a worked example of a good question set.

The sample run in the Claude Cookbook "Tool evaluation" notebook (Python, published September 10, 2025) loaded 8 numeric tasks from `evaluation.xml`. They covered compound interest, projectile distance, sphere surface area, population standard deviation, pH, a mortgage payment, photon energy and the larger root of a quadratic. Most prompts stated the answer format, for instance:

```
A sphere has a volume of 500 cubic meters. Calculate its surface area in square meters. Round to 2 decimal places.
```

The photon task asked for scientific notation, and the quadratic asked for the exact value. Since the notebook scores by exact match, Owen should spell out the format in his own prompts.